**`unstable_v2_resumeSession`**

`unstable_v2_resumeSession` resumes an existing session in the V2 Session API of the Claude Agent SDK. The TypeScript function takes two arguments. The first is the session ID, which identifies the session to resume, and the second is an options object, in which the model is set. In this call the variable `sessionId` holds the ID and the model is `'sonnet'`:

```typescript
await using session = unstable_v2_resumeSession(sessionId, { model: 'sonnet' });
```